**Register first, attach second: AWS KMS keys for Claude Platform on AWS workspaces**

Registering an AWS KMS key and linking it to a Claude Platform on AWS workspace are separate steps, both done at `platform.claude.com/data-controls/retention`, the Claude Console's Data retention page.

1. Set the dropdown menu at the top to **Organization** and, with the Admin role, register the key in the **Encryption keys** section.
2. Switch the same dropdown to the workspace and pick the registered key under **Encryption key**.